**My release pipeline's new build needs another content scan. Will the retry in claude.ai cover it?**

It won't. If claude.ai offers a retry, it scans the plugin's waiting version or, when there is none, the served version (the one members get). It cannot scan any other version, and a pipeline's new build is one of those.

The Plugins API has no request for a new scan either, and reading a version through it never starts one. The remaining way is to upload the same files as a new version, which gets its own scan. That works for an organization-owned plugin in a `manual` marketplace. When neither the retry nor the upload is open to you, contact support.